**Q: I assumed the discount on Anthropic's Message Batches API only covers the tokens I send in, and the model's output is billed at full price. Is that right?**

No, it covers both. Anthropic offers the Message Batches API, its asynchronous way of processing large groups of queries, at a 50% discount compared with standard API calls, and that discount applies to input tokens and output tokens alike. In its October 8, 2024 announcement, Anthropic framed the pricing as letting developers take advantage of infrastructure cost savings. The trade is timing: batches are for work that doesn't need a real-time response, and at launch each batch was processed within 24 hours.